**`nextPollMs` (MCP Events extension)**

`nextPollMs` is a field of the `events/poll` response that lets an MCP server adjust how often a client polls, as accepted in SEP-3415 (Final, created 2026-10-05). A server can raise it to back off when it is rate-limited upstream, or lower it to speed up when it sees activity. The value is ignored when `hasMore` is `true`. Clients SHOULD apply a configurable floor, 1000 ms by default, so that a misbehaving server cannot induce a tight loop.